**Which Supersql Skill Fits the Problem? A Decision Guide**

The Supersql plugin in the Claude marketplace divides its help into named skills. This guide matches three common problems to the skill that the plugin's listing describes for each.

**If the database will not connect, look to `supersql-connect-database`.** Its subject is connection strings that work. It covers Postgres hosted on PlanetScale, Supabase, Neon or AWS RDS, and Postgres on your own server. Within that, it addresses the choice between the direct address and the pooler (the host's connection pooler), TLS encryption, a role that can only read, and connection errors.

**If a query runs and the result is wrong, look to `supersql-check-numbers`.** The symptoms it names are totals that come out too high, rows that are missing, two reports that disagree, and a dashboard that does not match Stripe or the spreadsheet. The skill explains how to find the cause in a few queries. Joins that repeat rows are one cause it names.

**If the trouble is a messy file, look to `supersql-cleaning-files`.** It works on CSV, Excel and Parquet files using DuckDB SQL. The steps are to read the file as text, find the bad values, cast, trim, remove duplicates and save the result.

**If the question is about the database's design or condition, check the wider list.** The Supersql listing says that, besides connecting, the plugin's skills cover a database health check, indexes, schema design, slow queries and moving to Postgres.